**My MCP App makes no sense inside the chat. What happens if I declare only `fullscreen`?**

Claude puts a card in the conversation in place of the view, which is the rendered instance of your app's UI. That happens when the `availableDisplayModes` list that you pass to the MCP Apps SDK `App` constructor has `fullscreen` without `inline`:

```ts
{ availableDisplayModes: ["fullscreen"] }
```

When the user opens the view from the card, it opens in the side panel next to the conversation, or full screen where the panel can't open. Claude also tries to open the view in the side panel without a click when it calls the tool. Behind its card the view can stop running, and when it loads again it starts from your HTML.